**"Enabled" versus "adaptive": what separates them?**

*Beginner question, sorry. I see two values for the thinking `type` in Claude API examples and can't tell which to pick.*

The difference is who decides how much reasoning happens. With extended thinking, you choose a token budget. With adaptive thinking, there is no budget, and Claude determines when and how much to think.

```text
Extended: thinking: {type: "enabled", budget_tokens: N}
Adaptive: thinking: {type: "adaptive"}
```

Adaptive thinking reliably performed better in Anthropic's evaluations, so prefer it where your model supports it. Claude 4.5 and earlier models don't, and their users stay on extended thinking until they migrate to a newer model. Claude 4.7 and later models go the other way and answer `budget_tokens` with a 400 error.